**Q: So under Claude Code's sec-default, a plugin we list in managed settings skips all judging at registration?**

Not all of it. At `plugin.register`, a plugin whose id managed settings turn on in `enabledPlugins` or list in `prependPlugins` or `appendPlugins`, or one marked `requiredByOrganization`, continues past the user tier, where a person's installed mods sit. A person's mod cannot refuse or narrow it, but the organization's prepended and appended mods still judge it, and a refusal refuses the whole plugin. A namesake under the organization's id only escapes the person's own judges, and the `allowManagedModsOnly` option still keeps out its module. Plugins in the `prepend`, `append` and `builtin` tiers always pass sec-default.